A startup's only lawyer tries to scan past reviews for policy mismatches, but she never told the tool where those reviews are saved.

The policy-monitor skill in Anthropic's privacy-legal plugin (repository anthropics/claude-for-legal) anticipates this. If the `## Outputs` section of the plugin's config CLAUDE.md still contains `[PLACEHOLDER]`, the crawl sweep has no folder to scan, and the skill tells Claude to respond:

> "Outputs aren't configured yet. I can still run a direct-query check — describe what you're planning to do and I'll diff it against your current policy. To enable the crawl sweep, run `/privacy-legal:cold-start-interview` and provide the outputs folder path."

She has two options. She can describe a planned practice right away for a direct-query check against the current policy, or run `/privacy-legal:cold-start-interview` and supply the outputs folder path so that sweeps become available.